**A pairing session on a first Agent Skill script**

Noor was new to Agent Skills, the pre-built expertise that Claude can draw on to create documents through the Messages API. Her colleague Emil opened a Python SDK script in which `client`, `Path` and `tempfile` were already set up.

```python
response = client.messages.create(
    model="claude-opus-5-6",
    max_tokens=16000,
    container={
        "skills": [{"type": "anthropic", "skill_id": "pptx", "version": "latest"}]
    },
    messages=[
        {
            "role": "user",
            "content": "Create a presentation about renewable energy with 5 slides",
        }
    ],
    tools=[{"type": "code_execution_20260521", "name": "code_execution"}],
)

file_id = None
for block in response.content:
    if block.type == "bash_code_execution_tool_result":
        if block.content.type == "bash_code_execution_result":
            for output in block.content.content:
                file_id = output.file_id

if file_id:
    output_path = Path(tempfile.gettempdir()) / "renewable_energy.pptx"
    file_content = client.files.download(file_id=file_id)
    file_content.write_to_file(output_path)
```

"Do I need a different template for Word or PDF?" Noor asked.

"No," Emil said. "Anthropic's example requests for presentations, spreadsheets, Word documents and PDFs are built alike. Edit `skill_id` and the user prompt, and leave the other arguments alone."

She pointed at the loop. "Why check `type` twice?"

"The first check picks the right blocks out of `response.content`. The second confirms what the block holds. Only then do we walk `block.content.content` and read `file_id` from each output. Those type names are what current code execution tool versions return."

"And the last part?"

"It runs only when an ID was found, because `file_id` began as `None`. We build a path in the system temp directory, fetch the content from the Files API with `client.files.download`, and call `write_to_file` to put `renewable_energy.pptx` on disk."